AI Fluency for students on Claude Academy has three sections, each with 2 lessons. "Introduction and AI Fluency Framework" summarizes Delegation, Description, Discernment, and Diligence (the four Ds) as applied to student contexts. "AI Fluency Framework applications for students" applies the 4D framework to learning and career planning. "Conclusion & badge" is about developing personal commitments for responsible AI collaboration and maintaining agency.